Tomás, a new paralegal, needs to draft a summary today. He signs up for Claude with his firm's email address and sees an unexpected choice: join the firm's organization or continue with a personal account.

That prompt comes from organization discovery, which appears when a work email matches a discoverable Claude Team or Enterprise organization. What happens after he chooses to join depends on the firm's settings. With instant approval, he is added right away. Where admin approval is required, his request goes to the admin.

While waiting, Tomás can carry on with a personal account until the request is approved or denied. That option exists only if the "Restrict organization creation" setting is disabled.